Oskar has cloned Anthropic's claude-cookbooks repository and opened `capabilities/content_moderation/`. He wants to know which file makes decisions, which one talks to the model, and how to test everything together.

In this cookbook, "Content policy enforcement with Claude", `engine.py` and `pipeline.py` hold the rule engine and the two Claude stages, which are the compiler and the extractor. The notebook `guide.ipynb` imports them and covers the schema, rule language, engine, compiler, LLM assertions, extraction, adding rules from plain English, domain swap and evaluation.

For the end-to-end test, `evaluation/run_eval.py` runs the whole pipeline against the labeled samples in all three domains: ad creatives, product listings, and comments and reviews.

```bash
# from the repo root
uv sync --all-extras
# from capabilities/content_moderation/
python evaluation/run_eval.py
```